The Adspirer Ads & Performance Marketing Agent, a Claude marketplace plugin, runs what its listing calls wasted-spend audits. These audits surface keywords, ad sets, ASINs (Amazon product identifiers) and placements that are spending without converting. They also flag sudden shifts in cost or in conversion rate.